A 900-line log in which roughly 7 lines matter goes in, and a five-sentence answer written from a single brief comes out. That pattern, at about 31k tokens read per call (a trace median of 31,164 input tokens), led the 2026-10-08 audit of the single-agent-loop-kit support-desk example to decide that this subagent should be called as a tool. The subagent is diagnostics, and PLAN.md lists its verdict as "as-tool" at medium confidence, where the other six agents were rated high.